The logs backend that receives Cowork's OpenTelemetry events determines which analyses an organization can perform. Log aggregation systems, such as Elasticsearch and Loki, provide full-text search and log analysis. Columnar stores, such as ClickHouse, support structured event analysis and complex queries. Observability platforms, such as Honeycomb and Datadog, offer advanced querying, visualization, and alerting. Cowork sends its events through the OTel logs/events protocol, and monitoring is available for Team and Enterprise plans.